**Q: My app shows a user's calendar from an MCP server, and right now I re-read it on a timer. Is there a way to be told when it changes instead?**

There is, provided the server supports update notifications for individual resources, which it signals with `"subscribe": true` in its `resources` capability. In the Model Context Protocol (MCP), version 2026-07-28, your client sends a `subscriptions/listen` request and lists the URIs it wants to watch, for example `calendar://events/2027-06`, in the `resourceSubscriptions` filter.

That request returns a stream of update notifications. Whenever one of the watched resources changes, the server delivers a `notifications/resources/updated` notification on that stream. Your app can react to the notification by calling `resources/read` to fetch the current contents.